Claude Code users who want SAP Fiori development tools can find them in a plugin packaged as an MCP server. That plugin appears in the Claude plugin marketplace under the address claude.com/marketplace/plugins/sap-fiori-mcp-server, where the entry also links to the plugin's source. Its name is the SAP Fiori MCP Server.